A university library is moving its Ruby citation helper to Claude on Microsoft Foundry. Developers test on their laptops with a key, while the deployed app is meant to sign in with Microsoft Entra ID. They wonder whether that takes two libraries.

One class handles both. The Anthropic Ruby SDK provides `Anthropic::FoundryClient` as part of the main `anthropic` gem. For key-based access, the constructor takes `resource:` and `api_key:`:

```ruby
client = Anthropic::FoundryClient.new(
  resource: "your-resource",
  api_key: ENV["ANTHROPIC_FOUNDRY_API_KEY"]
)
```

For Microsoft Entra ID, the deployed app passes `azure_ad_token_provider:` in place of `api_key:`, still alongside `resource:`.

Environment variables are the alternative to constructor arguments. Setting `ANTHROPIC_FOUNDRY_RESOURCE` and `ANTHROPIC_FOUNDRY_API_KEY` supplies the resource and the key, which is convenient on the laptops because neither value has to appear in the code.